Someone who answers questions on Discord or in GitHub discussions, helps newcomers get started, facilitates a working group, or organizes or represents the Model Context Protocol (MCP) at events is building a record for advancement in the project. So is a person who triages and reproduces bugs, reviews and analyzes security, improves test coverage, or validates releases. The first set of activities is the Community Building pathway, and the second is Quality & Security. Both are recognized by the MCP Contributor Ladder, SEP-2148 (2026-01-15), a Final proposal that does not reflect changes made after finalization.